**Why the install screen lists more permissions than the Action needs**

Someone who only wants `@claude` to work in their GitHub workflows may notice that the installation requests access beyond what that job calls for. The reason is sharing. The Claude Code GitHub Action doesn't have an official app to itself: it uses the same app as Code Review and as pull request auto-fix in cloud sessions. GitHub gives each app just one set of permissions spanning everything it does, so the requested set reflects all of those features together. That shared app is the Claude GitHub App (github.com/apps/claude).